A technical writer lets Claude Code pull pages from her product's website and wants to stop approving each one. The links in her drafts are inconsistent: some spell the host with capitals, and a few end it with a dot, as in `example.com.`. She assumes each spelling needs its own entry.

One WebFetch permission rule handles them all. These rules take a `domain:` prefix and match against the hostname of the requested URL:

```json
{
  "permissions": {
    "allow": ["WebFetch(domain:example.com)"]
  }
}
```

Matching is case-insensitive. Claude Code also strips a trailing `.` from both the rule and the hostname, so `example.com.` and `example.com` count as the same host.

The rules support `*` wildcards too, as in `WebFetch(domain:*.example.com)`, but wildcards require Claude Code v2.1.172 or later to match fetches.